**Same cases, same prompt: scoring Claude models in an eval**

An eval that compares Claude models runs each of them on the same cases with the same prompt. A case is one input paired with the answer you expect. Holding both the cases and the prompt fixed leaves the model as the only thing that changes from one run to the next. In Claude Academy's fictional Meridian example, 50 reports went through one prompt on three models: Claude Haiku 4.5, Claude Sonnet 5, and Claude Opus 5.